Codes get renumbered, which is the reason Anthropic's legal-clinic plugin gives for telling law students to verify that every statutory citation in a research roadmap is current and correct. The statutes that Claude lists are to be presented openly as likely relevant and unconfirmed, under a label such as "Likely relevant statutes (UNVERIFIED — confirm currency and applicability)". These instructions for statutory starting points come from the plugin's `research-start` skill.